Randomization and blinding appear in the protocol as measures to minimize bias, and rescue medicine appears under concomitant therapy. The same part of the protocol describes the drug, biologic or device, its dosing and administration, and compliance with it. It also covers how the product is acquired and accounted for; its formulation, appearance, packaging and labeling; its storage and stability; and its preparation. All of these topics fall under Section 6, Study Intervention, of `FDA-Clinical-Protocol-Template.md`, the template in the clinical-trial-protocol skill of Anthropic's anthropics/healthcare repository.